**My test files are missing from Claude Code's diff panel, and the file list runs off the screen. How do I get around in it?**

The diff panel (opened with `/diff` in fullscreen rendering, Claude Code v2.1.287 or later) leaves test files and generated files out of its list, and it folds changes from before this session into a single line at the bottom. Click either count line to expand what it hides.

For navigation, click a file's row to jump to that file, and use the mouse wheel to scroll the panel. When the file list is longer than the space available, scroll it with `Alt+Up` and `Alt+Down`, or with `Ctrl+Up` and `Ctrl+Down`.